`client.beta.sessions.events.send(session.id, events=[...])` is the Python method for posting events to a Claude Managed Agents (beta) session, including a custom tool's output. For that purpose the event type is `user.custom_tool_result`. Below, `event` is the `agent.custom_tool_use` event in which the agent requested the tool: `event.input` holds the arguments, `event.id` goes into `custom_tool_use_id`, and `content` is a list of blocks.

```python
result = get_weather(**event.input)
client.beta.sessions.events.send(
    session.id,
    events=[{
        "type": "user.custom_tool_result",
        "custom_tool_use_id": event.id,
        "content": [{"type": "text", "text": result}],
    }],
)
```